One hunk of the diff that `/claude-api prompt-audit` (a Claude Code command for finding text written for another model) proposed for a support-desk prompt trims a "verify twice" rule to a single check:

```text
-After any refund or escalation, verify twice before submitting: re-fetch
-the order, re-check every figure in your reply against the fresh lookup,
-and review the reply a second time for errors.
+Before submitting a refund or an escalation, re-fetch the order and confirm
+every figure in your reply matches the fresh lookup.
```

The refund window, tone requirement and quality bar were deliberately kept as written.